A security engineer at a logistics company wants a nightly export of employee AI activity. She copies the key that the route-planning app already uses, calls the activity list, and gets a 404 whose message is only `Not found`. The URL is spelled correctly.

The key type is the problem. Her key starts with `sk-ant-api03-`, which marks a Developer API key, and that type does not work with Anthropic's Compliance API. The two key types it accepts are a Compliance Access Key (`sk-ant-api01-...`) and a Console Admin API key (`sk-ant-admin01-...`). When a request carries no API key, or a key that is neither of these, the usual response is status 404, type `not_found_error`, message `Not found`.

She should replace the app's key with one of the accepted types and resend the request.